MCP requests and responses stay unreadable to a network forward proxy even when it inspects the TLS connections of a Claude Enterprise MCP tunnel. The reason is a second layer of TLS: the inspected connection carries another TLS session within it, and the MCP traffic rides there. That inner session runs between Anthropic and the stack's own proxy, `mcp-proxy`.